The latest idle event is the one a Claude Managed Agents client consults to learn whether a turn is over. What counts on that `session.status_idle` event is its `stop_reason`. A session status of `idle` is not enough by itself, because a session can be idle while its turn is unfinished. A `stop_reason.type` of `requires_action` means the client should keep reading the stream, and any other type lets it stop. When the history holds several idle events, the most recent one is the one to go by.